A data scientist knows she should write tests before code but never does, because it feels like extra work up front. Diego Mateos, Senior Machine Learning Engineer at Rakuten, had not been working that way either until he used Claude Code, as he described in Anthropic's case study on Rakuten. In the test-driven development he describes, the tests come first and the feature is then built to pass them. "I wasn't naturally using test-driven development before, but Claude Code makes it so easy," Mateos said. "It generates comprehensive tests instantly, then builds features that pass them." He added that it completely changed how he develops and made him a much more efficient engineer.